Raising an exception isn't a recovery plan for a failed refresh in Claude Platform Linked billing (beta): certain retries end the connection, and certain failures call for pausing refreshes for all customers. Anthropic's plain Python sample handles none of that. It loads the app's client assertion JWT from the file that `CLIENT_ASSERTION_FILE` points to, posts to `https://auth.claude.com/v1/oauth/token` with `timeout=10` through `httpx2` (included with the Anthropic SDK), and finishes like this:

```python
if not response.is_success:
    raise RuntimeError(f"Refresh failed: {response.status_code} {response.text}")
return response.json()  # the new access_token and refresh_token
```